Claude Platform's legacy Cost API, served at `/v1/organizations/cost_report`, breaks down an organization's spending at the service level, in USD. Its cost types are token usage, web search and code execution. Priority Tier is the exception: because it uses a different billing model, its costs are absent from this endpoint, and Priority Tier usage is tracked through the usage endpoint, `/v1/organizations/usage_report/messages`. Both endpoints belong to the Usage and Cost API, which is supported for Claude Console organizations.